**Pre-built Agent Skills and the two APIs behind a finished document**

Pre-built Agent Skills give Claude specialized expertise for tasks such as creating documents, and producing a file with one through the Claude API takes three parts. First, a Messages API request names the Skill in `container.skills` and enables the code execution tool in `tools`. Second, the application reads the file ID from the response, which refers to the file that was created. Third, the application passes that ID to the Files API to fetch the file. The Messages API covers the creation step and the Files API covers the retrieval step.